Looking at Dagster+ runs from Claude and launching work from the conversation are both covered by named tools. On the retrieval side there are `get_run`, `get_run_logs` and `get_run_alert_notifications`. On the launching side there are `launch_asset_run` and `launch_job_run`. These five tools belong to Dagster+ MCP, a plugin in the Claude marketplace whose listing says users can read run logs and launch or rerun work.